An IT director at a national furniture retailer is asked to approve agents that remember things from one session to the next. Dozens of teams would use them. She has three questions: who can change what is remembered, whether changes leave a record, and whether her engineers can manage it all from code.

Anthropic says memory for Claude Managed Agents is built for enterprise deployments, and it names three features that line up with her questions. Scoped permissions set what access an agent has to a memory store, the shared place where memories are kept; one store might be read-only while another allows reads and writes. Audit logs track all changes and show which agent and session a memory came from. Full programmatic control means memories are files that can be exported and managed via the API. The feature was released in public beta.